Héctor wrote an MCP server with a tool that reviews proposed changes, and he has Claude Code calling it automatically before edits. The tool answers in friendly prose, such as a sentence explaining that the change looks unsafe. He wants that verdict to actually stop the edit, or at least to give Claude a note to work with.

The call comes from an MCP tool hook, a Claude Code hook with `"type": "mcp_tool"`, and such a hook needs the answer in a specific shape. To block an action or add context for Claude, the MCP tool must return a single text content item that contains only a hook JSON output object, the format hooks use to report decisions. Héctor changes his tool to emit exactly one text item, with the JSON object as its whole content and no introductory sentence, trailing remark, or second item beside it.